**Arguments of `client.messages.count_tokens`**

The Claude API's `client.messages.count_tokens` method, as called from the Anthropic Python SDK, accepts `system` and `tools` alongside `model` and `messages`. When those arguments are supplied, the `input_tokens` value on the result covers the system prompt and the tool definitions as well as the messages. In this example `MODEL` is a model ID and `TOOLS` is a list of tool definition dicts.

```python
count = client.messages.count_tokens(
    model=MODEL,
    system="You are a Senior Adjuster in Acme Insurance's auto claims unit.",
    tools=TOOLS,
    messages=[{"role": "user", "content": "Adjudicate CLM-001."}],
)
print(count.input_tokens)
```